Naming a package of instructions for a courier-routing app, a developer shortlists three labels: `Route Planner`, `anthropic-routes` and `planning-courier-routes`. He would like to know which of them is allowed.

The label is the `name` field in the YAML frontmatter of an Agent Skill's `SKILL.md` on Claude Platform, and four rules govern it. Its length is capped at 64 characters. Only lowercase letters, numbers and hyphens may appear. XML tags are not permitted. The reserved words `anthropic` and `claude` cannot be part of it.

`Route Planner` breaks the character rule with its capitals and its space. `anthropic-routes` contains a reserved word. Only the third candidate satisfies every rule:

```yaml
name: planning-courier-routes
```